**Why a user's `MCP_TOOL_TIMEOUT` has no effect in a Code session**

A user of Claude Desktop on 3P (third-party) may set `MCP_TOOL_TIMEOUT` and find that MCP (Model Context Protocol) tool calls in Code sessions follow a different limit. When the organization has configured a per-call MCP tool timeout for the app, that timeout extends to Code sessions and outranks the user's value. The administrator sets it with the configuration key `mcpToolTimeoutSec`.